**One C# clause for any 400-range response**

A C# developer may want a single `catch` that matches a malformed request, an unknown model and the other 400-range responses from the Claude API. Inheritance makes this possible. Classes such as `AnthropicNotFoundException` and `AnthropicBadRequestException` keep their own per-status identity, yet all 4xx classes in the Anthropic C# SDK share a parent named `Anthropic4xxException`. More specific clauses go ahead of it in the chain.